**Delegating in Claude Code without losing the conversation so far**

If a delegated worker needs everything already discussed, Claude Code can spawn one that begins with the entire conversation context. This is a forked subagent. The command depends on whether agent view, the background-session screen in research preview, is turned on. When it is on, `/subtask` creates the forked subagent, while `/fork` duplicates the full session as a background session running beside it. When it is off, `/subtask` is unavailable and `/fork` creates the forked subagent. Where fork mode is on, Claude also starts forked subagents on its own.